`anthropic.MessageBatchCancelParams{}`, written as an empty struct literal, goes in third position when the Claude Go SDK cancels a Message Batch (an asynchronous group of Messages API requests). The context comes first and the batch ID second. The literal is required even with no fields filled in, just as `Get` requires `anthropic.MessageBatchGetParams{}` after its batch ID.

```go
canceled, err := client.Messages.Batches.Cancel(ctx, batch.ID, anthropic.MessageBatchCancelParams{})
if err != nil {
    log.Fatal(err)
}
fmt.Println(canceled.ID)
```